**The Python, TypeScript, and Go SDKs ship prebuilt sandbox workers. Which should I pick for Claude Models on Google Cloud?**

None of them. On Claude Models on Google Cloud (Anthropic managed), a self-hosted environment in Claude Managed Agents (beta) is served by a worker that you write yourself. It calls the Environments Work endpoints directly and authenticates with Google Cloud credentials.

Permissions are simple: grant the worker's Google Cloud identity `roles/claude.user` on the project, a role that contains every permission a worker needs. Take care with where those credentials live, though. The worker runs the agent's tool calls, and its credentials must be kept out of reach of those calls.